Python is pre-installed in the container used by the Claude API's code execution tool. Running it involves both of the tool's capabilities. Claude writes the Python code with the file operations sub-tool, which creates, views and edits files, and then runs that code with a Bash command. Since the container has no internet access, the script can rely only on the pre-installed libraries.